**I revoked my Tunnels API token after installing MCP Tunnels, like I was told to. Now I want to add a route. Do I have to generate another token for every little change?**

You don't. In a Helm deployment of MCP Tunnels (private beta), config changes such as routes, replicas and NetworkPolicy need no API token. The chart's setup Job, which uses the token, is skipped on upgrades unless you pass `api.token`. Edit `values.yaml` and apply it:

```shell
helm upgrade mcp-tunnel \
  oci://us-docker.pkg.dev/anthropic-public-registry/charts/mcp-tunnel \
  --version 0.1.0 \
  -n mcp-tunnel \
  -f values.yaml
```

Leave `--version` in place so that Helm doesn't pull the latest chart. Rotating the tunnel token is different and does call for a fresh API token.